**Briefing: the design of the Picking the Right Model tau2-bench demo**

*What it is.* At the Code with Claude conference, the Picking the Right Model workshop used a Claude Code skill, eval-audit-and-sweep, published in the repository anthropics/cwc-workshops. Its file `references/tau2-bench.md` accompanies `sweep.md` whenever the evaluation being tested is Sierra's `tau2-bench`. It fills in harness-specific and demo-specific detail while the general sweep method stays unchanged.

*What varies.* The sweep covers 14 cells, each a single combination of model, thinking and effort. According to the skill, `claude-haiku-4-5` has no `effort` parameter and rejects `adaptive` thinking, which leaves it two cells: thinking off, and `{"type":"enabled","budget_tokens":4096}`. Both `claude-sonnet-4-6` and `claude-opus-4-7` accept the two controls, so each gets six cells from thinking off or `{"type":"adaptive"}` combined with `low`, `medium` or `high` effort.

*What stays fixed.* Every cell talks to the same simulated user, set with `--user-llm anthropic/claude-haiku-4-5`. That value follows the LiteLLM naming pattern used for all models, `anthropic/claude-<id>`. tau2 runs with `--max-concurrency 10`, and the sweep script launches all cells across all trials as parallel subprocesses.

*Which tasks.* The demo uses 20 airline tasks chosen by difficulty, measured over three attempts per task. Five are hard but solvable, with Haiku scoring 0/3 and Opus at high effort scoring 2-3/3. The set also takes every task on which Haiku scored 1/3 (there are 5) and every task on which it scored 2/3 (there are 8), plus 2 easy anchors. Task 7 was excluded since no configuration solved it.

*Rebuilding the list.* Run Haiku with thinking off over all 50 airline tasks several times, sort the tasks into buckets by pass count, and draw samples across the buckets.